**Q: Can I mark a user as "authorized" when I see an accept response in the event list?**

No. In Claude Managed Agents on Amazon Bedrock (beta), a `user.mcp_elicitation_response` with `response.type` of `accept` is not proof that the consent succeeded. Only the MCP server that asked knows whether it did, and it can ask again with a new `agent.mcp_elicitation` event.

An `accept` can also be sent when no consent has happened yet: it is the answer to use when the person needs a new link, besides the cases where your application completed the consent or the person already gave the same consent at a different link. Keep handling `agent.mcp_elicitation` events after you accept, and show any new request to the person.